**Troubleshooting: the internal help contact isn't showing in Claude**

*Applies to Claude Team and Enterprise plans.* The internal help contact is the person or team that an organization names for members' questions about access, seats and managed features. When it is set, members find it in Settings > Account under the label "Your organization's help contact", showing the email address plus the name, if one was added. If it seems to be missing or wrong, check these causes.

**You are the Primary Owner.** The contact never shows on the Primary Owner's own account page. This is expected. Ask another member to open Settings > Account and tell you what appears.

**The member is on a phone app.** The Claude mobile apps don't display the contact.

**The member belongs to several organizations.** Someone in more than one organization sees the contact of whichever organization they're using at the moment. An unfamiliar address may belong to a different organization from the one they had in mind.

**The Primary Owner's details appear instead.** Members see the Primary Owner's name and email when the organization has no contact set. A Primary Owner or Owner can set one.

**An email shows with no name.** The name is optional and appears only if it was entered.